**`stop_reason`, `stop_details.category` and `fallbacks` on Claude Fable 5.2**

`stop_reason` equal to `"refusal"` tells an application that Claude Fable 5.2 declined a Messages API request, and `stop_details.category` reports the category of that refusal. Code migrating from Claude Fable 5 should handle the first and read the second. `fallbacks: "default"` is an additional option to consider; it is in beta on the Claude API and on Claude Models on Google Cloud (Anthropic managed).